To work out which certificate authority (CA) a particular install of a Claude Enterprise MCP tunnel uses, compare a value from that install with the CAs listed under **Certificates** on the tunnel's page. The value to compare is 64 hexadecimal characters long and is the SHA-256 hash of the CA certificate, known as the CA fingerprint. On release 3.0.0 or later, you print it for the install with an `openssl x509` command.